A teacher has built a small browser game in which pupils enter a nickname, press a key to start and keep another key pressed to move. He is curious whether Claude has commands for all three kinds of input.

Three keyboard actions exist in `browser-use-demo`, the Browser Automation Demo in Anthropic's claude-quickstarts repository, and they work similarly to their counterparts in computer use, which provides general desktop control. `type` types text at the cursor and requires `text`, so it suits the nickname. `key` presses a key or a key combination and also requires `text`. `hold_key` holds a key for a duration and needs two parameters, `text` and `duration`. Like every browser action in the demo, these are implemented as methods in `browser_use_demo/tools/browser.py` with Playwright's async API.